**Q: Am I right that the price target in the initiating-coverage template is set on a 12-month view? What else sits in that block?**

You are right. The "Price Target & Recommendation" block in the initiating-coverage skill's report template, in Anthropic's anthropics/financial-services repository, gives a 12-month time horizon. It also holds the current price with its date, the price target, the upside or downside as a percentage, and a BUY / HOLD / SELL recommendation. Three catalysts close the block: near-term, medium-term and long-term, each with a timeframe. The repository stages such drafts for review and sign-off by a qualified professional.

```
Current Price:              $XX.XX ([Date])
Price Target:               $YY.YY
Upside/Downside:            ZZ%

Recommendation:             BUY / HOLD / SELL
Time Horizon:               12 months
```